**Q: Would a 2048-bit RSA key do for Claude's encryption key in Azure? What are my choices?**

It's too small: RSA keys must be 3072-bit or larger. Claude's customer-managed encryption keys (CMEK) accept three Azure Key Vault key types, identified by the `--kty` value of `az keyvault key create`:

| `--kty` | Key | Size | Vault tier |
| --- | --- | --- | --- |
| `oct-HSM` | AES, hardware-protected | 256-bit | Premium |
| `RSA-HSM` | RSA, hardware-protected | 3072-bit or larger | Premium |
| `RSA` | RSA, software-protected | 3072-bit or larger | Standard or Premium |

Anthropic strongly recommends `oct-HSM` for every new key. That recommendation covers new keys only: moving an existing RSA CMEK key to AES isn't currently supported.